**Q: I'm new to administering Claude Enterprise. Is there only one company-wide spending cap, or can I set budgets for smaller sets of people?**

You can go narrower than the whole company. Claude Enterprise plans have a hierarchical spend control system with three levels:

1. **Organization**, which covers the entire Claude Enterprise org.
2. **Group controls**, which cover groups defined with role-based access controls (RBAC).
3. **Individual**, which covers one specific user.

The Primary Owner or an Owner sets the limits at each level, and spend limits are managed under Organization settings → Usage. The levels cascade, meaning no user can exceed the organization-level limit. Take care with that top level, because reaching it cuts off Claude Enterprise access for all accounts.